**One configuration is borderline on both quality and cost. Do both get a rerun?**

Only the quality side triggers one. A measured latency search for a Claude API workload, which weighs many speed changes on an eval, handles the two thresholds differently. For quality, a point estimate within the noise of the bar is measured again in another pass before any verdict, and it is reported as undecided if it stays inside the noise. For cost, no extra pass is called for: a cost per task within the noise of the cost limit simply counts as within the limit. Your configuration is therefore already acceptable on cost, and its quality verdict waits for the next pass.